**Saving conversation history for the commerce-agents shopping agent**

A host application for the anthropics/commerce-agents shopping agent can save the conversation list after a turn exactly as it stands. The reason is that a turn only adds to the end: a system message holding the profile, cart, memory facts, page and clock, then assistant messages and tool results, with earlier entries left unedited. The separate loop for a model before 5.5 differs, since it compacts long conversations. The list in question is `messages`, which must end with the user's message when the host calls `agent.stream_turn(messages, session, state)` on a `ShoppingAgent`.